Priya's platform team already runs a distributed SQL cluster that accepts Postgres clients, and she would like to avoid adding another database just so developers can sign in to Claude Code through the company's identity provider. She asks whether the existing cluster will do.

It won't. The Claude apps gateway, the container that sits between Claude Code and the organization's inference upstream, stores its state in a PostgreSQL database, and that database must be PostgreSQL itself. Databases that only implement the Postgres protocol, including distributed SQL databases like Priya's, aren't supported.

Her team can run PostgreSQL themselves or use a managed PostgreSQL service, since the gateway accepts either. In both cases the server must be at the gateway's minimum PostgreSQL version or later. Priya provisions a managed instance and puts its address in `store.postgres_url` in `gateway.yaml`.